**Code review: budget tracking in a hill-climbing runner**

A runner for an eval hill-climbing loop on a Claude app (the `/claude-api hillclimb` workflow, where each round writes to its own `vN/` directory) was submitted with this logic, shown as pseudocode. It runs on a CI runner.

```
total_spend = total_spend + cost_of_successful_cases   # after each round
log(total_spend)
log(score_of_private_held_out_cases)
```

**The counter has to go.** Cumulative spend is never a maintained counter in this loop. Recompute it from the files each time it is needed:

```
spend = sum(cost_usd) over every vN/results.jsonl
      + billed usage on failed attempts in each variant's errors.jsonl
```

**Failed attempts are missing.** Each variant has an `errors.jsonl` sidecar that records the billed `usage` of attempts that failed. That money was spent whether or not a score came back, so it counts against the budget. Adding only successful cases understates the total.

**The held-out score exists only in the log.** These cases were privately authored, but that grants no exemption: a number that will be reported belongs in the recorded `vN/` layout, and so do the held-out cases and their raw results. A run log cannot be the sole home of any reported figure.

**Nothing survives the job.** A CI runner is ephemeral, as is a remote session. Add a step that copies each round's `vN/` to storage that persists afterward. Since the spend total is summed from those per-round files, losing them would also lose the inputs to the budget calculation.